A veterinary clinic's office manager, Grace, doubts that a home-built routine for her monthly stock report could be as dependable as the ones that came with the software. Her specific worry is a month when a figure is missing and something fills the gap with a guess.

The `build-agent` skill in Anthropic's Small Business plugin holds each new skill to the same requirements as every shipped skill:

- The name and folder match, in lowercase with hyphens.
- The description says what the skill does **and** when to trigger it, in third person.
- There is a real fallback for when a connector, a link to one of the business's tools, is missing.
- Anything consequential has an approval gate.
- It never invents a number; missing data is reported as missing.

The last requirement covers Grace's worry: an absent figure is to be reported as absent.